When Claude Code v2.1.242 or later offers no way to sign in to the Claude Console without an API key, check the environment and settings. Cloud provider use removes the choice; examples are Claude Platform on AWS, Microsoft Foundry, Amazon Bedrock, and Google Cloud's Agent Platform. So does `forceLoginOrgUUID` in any settings file, or `forceLoginMethod` set to `"claudeai"`. Another cause is an unreadable managed settings source on the machine, such as an MDM profile, the managed settings file, or cached server-managed settings, when no other managed source provides a policy. Each of these hides the keyless Console sign-in option.